**Serving every end customer with Enterprise Frontier Safeguards**

To reach all of an offering's end customers (your own customers) with Enterprise Frontier Safeguards (EFS) on Claude Platform, the product must reliably restrict Claude's instructions, its output, or both. Under that arrangement, the only customers who need to be eligible are the ones storing their own safety data and reviewing their own Safety Cases. An offering built this way is non-promptable. The rule described here is for Claude Platform itself, as distinct from a cloud platform such as Claude Platform on AWS.